**Planning capacity and cost for a script that calls tools in a loop**

A loop that checks the health of three endpoints, `us-east`, `eu-west` and `apac`, and reaches all of them makes three tool calls as far as Claude API rate limits are concerned, even though one script issued them. The limits are no different from those on ordinary tool calls. For budgeting, the price to look up is that of code execution. Both rules describe programmatic tool calling, where Claude's code invokes tools in the code execution container under tool version `code_execution_20260120` or later.